A marketing coordinator runs short campaigns, each with its own phone number that should ring the sales team's Zoom Phone call queue and be detached when the campaign ends. The developer automating this asks which permissions attach and detach numbers.

According to the granular OAuth scopes reference in the partner-built Zoom plugin for Claude, Assign numbers to a call queue uses `phone:write:call_queue_number`. The call queue endpoints Unassign a phone number and Unassign all phone numbers share `phone:delete:call_queue_number`. Each scope is listed with an `:admin` or `:master` suffix, for example `phone:delete:call_queue_number:master`.

The endpoint names need care, because the Auto Receptionists table has rows with the same two unassign names, and those use `phone:delete:auto_receptionist_number` with the same suffixes. For queues, the developer takes the `call_queue_number` scopes from the Call Queues table.